An office manager asks Claude for three things in one morning: post a reminder to the team, prepare a note she will look over before sending, and put together a formatted document to share in the workspace. She wonders whether the same writing rules cover all three. They do. The slack-messaging skill, from the partner-built Slack plugin in Anthropic's knowledge-work-plugins repository, says to apply it whenever composing, drafting or helping the user write a Slack message. It names three tools where this includes their use:

```
slack_send_message
slack_send_message_draft
slack_create_canvas
```

The trigger is the act of writing a Slack message, so helping her word a note counts as well. In each case the skill's guidance on structure, etiquette, tone and mrkdwn, Slack's own markup syntax, is what Claude is told to follow.